The freshness check in the `data-consolidate` skill exists to deal with one specific problem: an export that quietly stops arriving while nothing anywhere reports an error. That silent halt is the failure mode recorded for tier 7 connectors, one of the numbered connector categories in the failure table of the custom-connector skill. Both skills belong to Claude for Manufacturing, the Anthropic plugin in the claude-plugins-official repository.